Combining delegation to subagents, background workflow programs and advisor consultations in a single agent does not force a choice among them: Claude Managed Agents (beta) allows all three at once, with each one turned on or off separately. The configuration lives in the agent's definition, inside a block that has a `type` field. That block is `multiagent`, and the type supporting the combination is `multiagent_20261001`, which Amazon Bedrock does not provide.